If your native 1M models in Claude Code compact near 400K after you dismissed a one-time prompt, that's expected: they were on `auto`, and dismissing "Autocompact now defaults to 400k tokens" leaves every setting as it was. Your decision isn't final, whichever way you responded. For the current model, `/autocompact 1M` sets the full window and `/autocompact auto` returns it to the tuned default.